**Q: Our parent org is setting up Centralized Management, and each child organization has to sign off. Does the Claude Compliance API log those sign-offs anywhere?**

It does. The activity feed at `GET /v1/compliance/activities` has an activity type named `parent_organization_centralized_management_organization_updated`. One of these is recorded when an organization's approval of its parent organization's Centralized Management setup changes. The same type also covers the case where the organization's administrators were reminded to approve, so not every event marks an actual change of approval. The `action` field tells you which case you are looking at. Each event carries `parent_organization_id`, which names the parent organization running the setup and looks like "parent_org_01HX...". To see only these events, filter by type:

```
GET /v1/compliance/activities?activity_types[]=parent_organization_centralized_management_organization_updated
```